Grace, a backend developer at a furniture retailer, corrected the settings for where Claude API traces are sent. Two things puzzle her. The old delivery results still appear right after her fix, and later, when new results show up, the last-modified time hasn't moved.

Both behaviors are expected in the Claude API's beta Telemetry Destinations. A telemetry destination is an OpenTelemetry destination registered for an organization, and its delivery health fields hold the most recent delivery results that the API records. Changes to the destination's configuration or state don't reset these fields, so the old results survive her edit. Changes to these fields don't change the destination's `updated_at`, so the timestamp stays put. Both rules apply to `BetaTelemetryDestinationDeliveryHealth` and to `BetaTelemetryDestinationSignalDeliveryHealth`. To follow deliveries, Grace reads the health fields themselves.